Legistry does not execute bank transfers. Its Claude marketplace listing says so directly: "Legistry führt keine Überweisungen aus." When Claude handles payments through the Legistry connector, which serves German GmbH and UG companies, those payments are only recorded as bookings (Buchungen) taken from bank statements (Kontoauszüge). Recording a payment this way is a bookkeeping entry, not a transfer of money.